**`client.beta.organization` in Anthropic PHP SDK 0.44.0**

`client.beta.organization` is where the Anthropic PHP SDK placed the Admin API organization resources in version 0.44.0, released on 2026-08-26. The resources sat under the client's beta namespace in that version. Version 0.44.0 additionally added the `thinking-display-updates` beta and a type named `SessionThreadAgentEntry`, which represents a session thread's agent.